**Can I build the `Shader` module path dynamically?**

*My Claude Code mod has several shader files, so I planned to store the path in a variable and pass `module: shaderPath`. That works like any other prop, right?*

No. The `module` prop of the `Shader` element, which names the shader file for an animated backdrop in the Desktop app's Code tab, has to be a string literal written directly in the call. The path is resolved relative to the file that draws the element. When `hooks/register.js` draws it and the shader is `hooks/glow.ts`, write:

```javascript
return Shader({
  module: './glow.ts',
  values: { warm },
  children: [Svg({ source: STILL, alt: 'A dark blue background' })],
})
```

Here `STILL` is your SVG markup and `warm` is a number the shader declares. `Shader` requires Claude Code v2.1.326 or later in the Code tab.